Amara works on four feature branches of one repository, each checked out in its own git worktree, and she keeps a few unrelated projects on the same laptop. When she can't recall where a Claude Code conversation happened, she changes into each folder in turn and runs `claude --resume` until it shows up.

Two keys in the session picker, the list of saved conversations that `claude --resume` opens, remove the need for that tour. By default the picker covers the current worktree plus sessions started elsewhere that added the current directory with `/add-dir`. Pressing `Ctrl+W` widens the list to all worktrees of the repository, which suits a conversation from one of her other branches. Pressing `Ctrl+A` widens it to every project on this machine, which suits one she can't place at all.